**Do the messages usage report and usage analytics need different permissions?**

They share one. On Claude Models on Google Cloud (Anthropic managed), the messages usage report at `GET /v1/organizations/usage_report/messages` and the usage analytics route at `GET /v1/organizations/analytics/usage` are authorized by the same IAM permission. A script that is allowed to fetch one of them is therefore allowed to fetch the other. That shared permission is `usageAnalytics.list`, and `roles/claude.admin` is the only one of the three predefined roles that contains it.